An operations engineer at a media company maintains a pile of automation scripts. Whenever a folder moves or an assumption shifts, one of them fails, and she has to rewrite it step by step. She asks how an AI agent would differ from yet another script.

Anthropic's article on the key benefits of agentic coding makes this comparison directly. Traditional development automation, it says, requires predetermined scripts in which every step is mapped in advance, and these scripts break when assumptions change. Agentic systems, AI agents such as Claude Code that execute development tasks autonomously, work differently in the article's description. They assess tasks dynamically, choose appropriate tools based on context, evaluate the results, and adjust their strategy when an initial approach fails.